Darnell keeps an inventory of every script at his company that touches a credential. Two entries call the Claude API, each with a path that ends in `_token`, and he has to record what they are called and what status they have.

They are the two token operations among the Claude API's organization MCP Tunnels endpoints. Reveal Tunnel Token and Rotate Tunnel Token both use POST, and both are deprecated:

```
POST /v1/organizations/tunnels/{tunnel_id}/reveal_token
POST /v1/organizations/tunnels/{tunnel_id}/rotate_token
```

Since the method and the start of the path match, the final segment identifies the operation: `reveal_token` for Reveal Tunnel Token, `rotate_token` for Rotate Tunnel Token. One detail could trip him up. Revealing sounds like a read, yet the endpoint is a POST and not a GET. In each path, `{tunnel_id}` stands for the tunnel's identifier. Darnell flags both inventory rows as deprecated.